**`CLAUDE.md`: what belongs in it**

`CLAUDE.md` is the project file that Claude Code loads automatically in every session. It should hold things that tooling can't enforce and that a new teammate would get wrong on day one, such as "deploy from release, not main", "all IDs are strings" or "never call the DB directly from a route handler." Keep it under two screens, because longer files get skimmed. If Claude Code isn't following it, trim it to the rules that matter, move hard rules near the top, and use imperative language: "Never X. Always Y."